**How is the `/fto-triage` memo headed, and when does it get marked privileged?**

In the ip-legal plugin of Anthropic's claude-for-legal repository, the memo template for the freedom-to-operate triage begins like this:

```markdown
[WORK-PRODUCT HEADER]

# FTO Triage — First Pass (NOT AN OPINION)
```

The placeholder at the top is replaced by the work-product header taken from the `## Outputs` section of `~/.claude/plugins/config/claude-for-legal/ip-legal/CLAUDE.md`. The `fto-triage` skill tells Claude to mark the document as privileged if the user's role is lawyer. When the role is non-lawyer, a separate step called the non-lawyer gate applies: the user is told that the output is a research triage rather than legal advice and receives a one-page brief to bring to an attorney alongside the full memo.